**New to the Claude Java SDK. What does a request look like, start to finish, when I want JSON back in a fixed shape?**

You want JSON outputs, which set the format of Claude's response. Give the builder a class through `outputConfig()`, and both the params and the response become typed:

```java
static class ContactInfo {
    public String name;
    public String email;
    public String plan_interest;
    public boolean demo_requested;
}

void main() throws Exception {
    AnthropicClient client = AnthropicOkHttpClient.fromEnv();

    StructuredMessageCreateParams<ContactInfo> params = MessageCreateParams.builder()
        .model(Model.CLAUDE_OPUS_5_6)
        .maxTokens(1024)
        .addUserMessage("Extract the key information from this email: ...")
        .outputConfig(ContactInfo.class)
        .build();

    StructuredMessage<ContactInfo> response = client.messages().create(params);
}
```

The builder starts from `MessageCreateParams` but produces a `StructuredMessageCreateParams<ContactInfo>`, and the call to Claude Opus 5.6 returns a `StructuredMessage<ContactInfo>`. Declare `ContactInfo` as a top-level class or a `static` nested class, as shown.